**Q: My understanding is that Anthropic's AI for Science grants come as usage credits. Have I got that right?**

That's correct. AI for Science is Anthropic's grant program for ambitious research, and it funds months of sustained work through extra usage credits. According to Anthropic, the program has backed hundreds of projects so far, spread across institutions and scientific domains. It also connects to the Claude Team plan for scientists, Anthropic's discounted plan for academic and nonprofit research groups: when a project on that plan outgrows its existing capacity, AI for Science is where the group applies for additional credits.